**Is a separate Claude Code install needed to build agents?**

Usually it is not. A native Claude Code binary ships inside the TypeScript and Python packages of the Claude Agent SDK, so installing the SDK is enough in most cases. Some installs do come without the binary, though. This happens in Python when pip picks the source distribution over a platform wheel, and in TypeScript when npm optional dependencies are omitted.